Three secrets are needed, in addition to the repository variables, for the GitHub Actions workflows of Anthropic's long-horizon coding agent demo to run in a fork or new deployment. The checklist in LEARNINGS.md of the archived riv2025-long-horizon-coding-agent-demo repository, a project that builds applications from GitHub issues with AWS Bedrock AgentCore and the Claude Agent SDK, gives them as `AWS_AGENTCORE_ROLE_ARN`, `AWS_ACCESS_KEY_ID` and `AWS_SECRET_ACCESS_KEY`.